`COMPOSE_FILE` is the shell variable you export to run the self-hosted Claude Managed Agents Docker Compose stack with the release's mock sign-in provider:

```bash
export COMPOSE_FILE=docker-compose.yml:docker-compose.oidc.yml
```

The export applies only to the terminal in which it ran. Any new terminal that you open for `docker compose` needs the same line again. The mock provider is for throwaway data only, because it grants an administrator's token to anyone who reaches it.